Lena is switching a shared Windows workstation in a design office from standard Claude Desktop to the offline package. Listing packages with `Get-AppxPackage` and `Get-AppxProvisionedPackage` showed one installed package, provisioned, with an older `Version` than her offline `.msix`. Her instinct is to uninstall first, but in this case she should remove nothing.

She has each signed-in user select **☰ > File > Exit** in Claude Desktop, and she backs up each user's data. Then, in an elevated Windows PowerShell session, she runs:

```powershell
Add-AppxProvisionedPackage -Online -PackagePath <path to offline .msix> -SkipLicense
```

The change isn't immediate for the people using the machine: users get the new version after they next sign in to Windows.